Forty new hires start on Monday at an insurance brokerage, and the operations engineer wants a script to enroll them in Zoom Phone together, give two of them a role, and adjust a policy for their group. He checks which OAuth scope, or requested permission, lists such administrative work.

The Zoom plugin's classic scopes reference in anthropics/knowledge-work-plugins points to `phone:write:admin`. "Batch add users" enrolls the hires, "Add members to roles" handles the two role holders, and "Update group policy" changes the policy. The scope also lists "Update phone account settings", "Update user policy", "Update a phone role", "Delete members in a role", "Add phone role targets" and "Delete phone role targets". It further covers setting templates, alert settings, external contacts and directory backup routing rules. Its description, "View and manage all users' phone information", matches the script's reach.